CourtListener is the research connector that the `cold-start-interview` skill names when it advises users of Anthropic's law-student plugin (claude-for-legal repository) about citations. Students who have such a connector are told to wire it up before their first IRAC practice or case brief that leans on citations; in Cowork this is done under Settings → Connectors. Without one, the plugin says, "I'll flag every citation as unverified — cross-check against your casebook or bar-prep service."